The local session messages endpoint of the Compliance API reads transcripts of sessions that run on users' machines:

```text
GET /v1/compliance/apps/sessions/local/{session_id}/messages
```

It alone returns the 429 with error code `transcript_read_server_busy`, which might occur for a page of a very large session under either `order` value. Wait the number of seconds in `retry-after`, then send the identical request, keeping the same `page` value or none if it had none. Do the same again if the error returns.